**A minimal `SKILL.md` file**

`SKILL.md` is the file that defines an Agent Skill. In its minimal form it opens with frontmatter, a block of fields between two `---` lines, and continues with instructions written in Markdown. The opening of the dice-rolling skill `roll-dice` shows the layout, with `name` and `description` in the frontmatter and the first instruction beneath:

```markdown
---
name: roll-dice
description: Roll dice using a random number generator. Use when asked to roll a die (d6, d20, etc.), roll dice, or generate a random dice roll.
---

To roll a die, use the following command that generates a random number from 1
to the given number of sides:
```